**So my app executes a contract-lookup tool itself and sends the output back to Claude. If that output is a document, can Claude's answer point to it as a citation?**

Yes. Anthropic launched support for citable documents in client-side tool results on September 3, 2025. A client-side tool result is the output that your own application returns to Claude after handling a tool call, which describes your contract lookup. With that launch, a document placed inside such a result could be cited. A related but separate feature is search result content blocks, launched in beta on July 3, 2025, which let tools return search results with source attribution for RAG applications.